The environment key check is a Kubernetes Job that self-hosted Claude Managed Agents runs once the servers have started. It compares each environment's key with the database. After a restore, the database lacks any key that was created later than the backup, so the check fails and `helm upgrade` fails with it, even though every server is ready. In that situation, find out whether an environment key has to be replaced.